**Following an application's progress**

Three weeks after a credit union applied to Anthropic, the developer of an employee-training product is still refreshing her inbox for a yes or a no.

For customers who apply directly for Enterprise Frontier Safeguards (EFS), Claude Platform shows progress on the user profile. A scheduled job retrieves it with `GET /v1/user_profiles/{id}`, or in Python:

```python
client = anthropic.Anthropic()

profile = client.user_profiles.retrieve(profile_id)
```

The job checks three feature statuses: `storage`, `cmek` and `human_review_exemption`. All three turn `active` after two events: Anthropic approves the credit union, and the credit union accepts the EFS terms in the Verification Portal.

Polling can miss a negative outcome, because the response might not show a decline. The developer should ask the credit union where its application stands, and keep serving it as a customer without EFS in the meantime.